# Token usage by dimension in the Claude API

The Claude API's Get Token Usage By Dimension endpoint, `GET /v1/organizations/analytics/usage`, reports how many tokens an organization used over a date range and splits the total along the dimensions that the caller chooses. Its figures cover all usage, including usage that cannot be attributed to a seat user. The endpoint is in beta, and callers authenticate with an Admin API key or with an API key that has the `read:analytics` scope.

The shape of the response follows from two parameters. `group_by[]` names the dimensions, and `time_bucket_width` optionally slices the range into time buckets. Each row stands for one combination of dimension values (and one bucket, if buckets are requested) that had usage in the range. Rows are ranked by the `order_by` metric or ordered by time bucket, and paging through the result yields every combination, not a capped top set. When neither parameter is sent, one row aggregates the entire range.

At most 5 dimensions can be combined, drawn from this list: `actor`, `actor_type`, `agent_id`, `api_key_id`, `claude_project_id`, `claude_tag_category`, `claude_tag_user_id`, `context_window`, `deployment_id`, `environment_id`, `inference_geo`, `model`, `organization_id`, `product`, `rbac_group_id`, `service_tier`, `session_id`, `slack_channel_id`, `speed`, `user_profile_id` and `workspace_id`. Grouping by `model` and `product`, for example, produces one row for each model and product pair that was used.

HIPAA readiness limits availability. An organization that has it enabled receives a 400 error from this endpoint. A parent organization reporting across its child organizations gets a report without the children that have HIPAA readiness enabled, and if it has children and every one of them has it enabled, the request returns a 400 error.